Before letting her team adopt a new writing aid, a head of product at a retail company wants to know what happens between typing a command and having a finished status report. The stakeholder-update skill in Anthropic's Product Management plugin lays out a five-step workflow for Claude:

1. Determine the update type by asking whether it is weekly, monthly, launch or ad-hoc.
2. Determine the audience by asking who the update is for.
3. Pull context from connected tools, or ask the user for it when none are connected.
4. Generate the update, structured for the target audience.
5. Review and deliver, which includes asking about tone, detail level or emphasis and offering to format for the delivery channel.

The first two steps are questions to the user, so type and audience are settled before any drafting begins.